Step 1 of the Clinical Trial Initialization Skill, in the clinical-trial-protocol skill of Anthropic's anthropics/healthcare repository, is titled "Determine Intervention Type." It instructs Claude to settle, before anything else, whether the trial concerns a device or a drug, and it supplies the prompt to show the user:

```
Is this a clinical trial protocol for:
1. Medical Device
2. Drug/Pharmaceutical

Please select (1 or 2):
```

The answer decides which set of information Step 2 asks for.